Ravi's gateway logs the unique ID inside every token it receives. He tries to trace one token back to the coding session that used it, but his join on the mint identifier returns no rows.

He is matching the wrong field. On a Compliance API `ccr_agent_proxy_anthropic_oidc_token_minted` activity (`GET /v1/compliance/activities`), `mint_jti` identifies the mint attempt, while `token_jti` is the issued token's own `jti` claim. The two values differ. `token_jti` exists to match the event to the token that a gateway or cloud provider received from the Claude Code agent proxy.

```python
hit = [e for e in minted_events
       if e.get("token_jti") == gateway_jti]
```

`token_jti` is set only when `issuance_path` is `proxy_record` or `direct`, only for live sessions, and only when the identifier could be read. Ravi's Python lookup can therefore come back empty for some tokens.